**Strengths, weaknesses and reasoning in model grading**

Strengths, weaknesses and reasoning are the three things to request from a model grader alongside its numerical score. A model grader is an AI model that scores outputs in a prompt evaluation, typically from 1 to 10. Claude Academy's course on Claude with Google Cloud's Vertex AI advises asking for more than just a score, because the added items force a more thoughtful evaluation and prevent the grader from defaulting to middling scores like 6.